Running the tool loop, applying browser URL and file policies, and calling an approval callback are tasks that a developer can hand to an SDK when building on Claude's browser use or computer use tool. The developer still sets the policies, supplies the callback and writes the setup-specific code. This arrangement comes from the beta classes for those two tools in Anthropic's Python and TypeScript SDKs, announced on October 7, 2026.